**After a developer signs in to our organization from the terminal, where does Claude Code save that login? I figured it's always the OS keychain.**

Not on every platform. Claude Code keeps the organization sign-in, which it uses to download Enterprise Admin Console settings, in its credential store on the developer's computer. The sign-in to your gateway or Amazon Bedrock proxy goes in the same place. What the store is depends on the operating system:

- **macOS**: the Keychain, or the file `.credentials.json` in Claude Code's configuration directory if the Keychain refuses the write
- **Linux**: `.credentials.json` in the configuration directory
- **Windows**: that same file or Windows Credential Manager

The configuration directory is `~/.claude` by default.